**I typed the exact ID from my Claude Code channel's permission prompt in the right format, and the terminal dialog still didn't close. Is relay broken?**

Possibly not. You may have hit a repeated ID. If an earlier prompt in the same Claude Code session had the same request ID, Claude Code drops every channel verdict that carries it. The rule exists so that a reply intended for one prompt can't approve the other.

Resending from chat won't help in that case, so answer this prompt at the terminal instead. Repeats are rare, because each ID is five random letters. Permission relay, which forwards tool approval prompts to a channel, is part of Claude Code channels, currently in research preview.